**Instructions for Claude** is the setting in unified Claude (chat and Claude Cowork in one conversation) for preferences that apply to every conversation. You find it under **Settings > Your Claude**. It also covers Cowork's **Global instructions**, which are part of this setting. Because of that, anyone who used Cowork before should open the setting and check that the instructions there are the ones they want Claude to follow across all conversations.